Connectors link Claude, Anthropic's AI assistant, to the tools that you use. Google Workspace, Slack, and Notion are examples, and many more are available. Once a tool is linked, Claude can work with your actual data from it. The Connector Directory is the place to browse the options and connect your tools.